Cleanup code for a Claude Managed Agents session (beta) can skip threads that belong to a dynamic workflow run, because the server archives each of them by the end of its run. Trying to do it early fails: as long as the run is open, an archive request for one of its threads is rejected, unless the server archived that thread already. The rejection is a 400 whose `error.details.error_code` is `"workflow_run_open"`.